**Worked example: budgeting schema complexity for an agent on Claude Fable 5.2**

An order-management agent on Claude Fable 5.2 uses strict tool use, the part of structured outputs in which a tool marked `strict: true` gets inputs that follow its schema. On Claude Mythos Preview and models numbered 5.5 or lower, three limits apply to each request, alongside additional internal limits.

| Budget | Maximum per request | What counts |
| --- | --- | --- |
| Strict tools | 20 | Tools with `strict: true` |
| Optional parameters | 24 | Parameters missing from `required`, in strict tool schemas and JSON output schemas |
| Union-type parameters | 16 | Parameters using `anyOf` or a type array such as `"type": ["string", "null"]` |

The agent sends ten tools, four strict and six non-strict. Only the four count toward the cap of 20.

Each strict tool has six optional parameters. No single tool looks complicated, but the totals are combined across the request, and four times six is 24. The optional budget is fully spent. Adding a JSON output schema with one optional property would bring the total to 25.

The team considers converting all 24 parameters to required and nullable. That empties the optional budget but creates 24 union-type parameters, eight more than the 16 allowed. Unions also carry exponential compilation cost.

A mixed plan fits. Ten of the parameters always have a sensible default, such as a page size or a sort direction. Those become required, and Claude supplies the default explicitly. Fourteen optional parameters remain and no unions are added. The change also simplifies the grammar that the API compiles from each schema, since every optional parameter roughly doubles part of that grammar's state space. The same move is the remedy when a request returns `Schema is too complex for compilation.`